The tres-asset-balance-validation skill, which belongs to the TRES Finance plugin for Claude Code, compares TRES wallet balances with DeBank data and fetches two DeBank endpoints via bash for each EVM wallet:

```
https://pro-openapi.debank.com/v1/user/all_token_list
https://pro-openapi.debank.com/v1/user/all_complex_protocol_list
```

The first supplies token balances and covers all chains without requiring a `chain_id`. The second supplies DeFi protocol positions, returning LP, staking and lending positions together with their underlying token amounts.